**mcp-builder: core infrastructure in Phase 2**

The mcp-builder skill, found in Anthropic's anthropics/skills GitHub repository, guides Claude through building MCP (Model Context Protocol) servers, which let LLMs interact with external services through tools. In Phase 2, Implementation, it has a step called "Implement Core Infrastructure." That step asks for four shared utilities: an API client with authentication, error handling helpers, response formatting in JSON or Markdown, and pagination support. It comes after the project structure is set up and before the individual tools are implemented.